**The Include your draft PRs toggle**

**Include your draft PRs** is one of the **Customize** toggles under **PR Steward** in **Settings > Code** on claude.ai. While it's on, PR Steward, the Claude Code agent for GitHub pull requests, works on your drafts in repositories that an Owner set to include drafts. It also works on your drafts in a repository that an Owner set to **Manual**, when someone asks for it on the draft. With the toggle off, PR Steward doesn't start on your drafts in either case.